**I like exhaustive matches in Rust. If I list every `ContentBlock` variant in the Claude SDK, can I drop the catch-all arm?**

No. A `match` on `ContentBlock`, the enum for the blocks in a Claude response's `message.content`, always needs a wildcard arm such as `_ => {}`. The Claude API can add new variants, so the set you list today isn't guaranteed to be complete. Handle the variants you care about and let the wildcard take the rest:

```rust
use anthropic::types::messages::ContentBlock;

for block in &message.content {
    match block {
        ContentBlock::Text(block) => println!("{}", block.text),
        _ => {} // required, since new variants can appear
    }
}
```

This applies to Anthropic's official Rust SDK, the `anthropic` crate from 0.1.0, which is in beta.